An OpenAPI spec may yield a far more elaborate schema than the four-field object needed to extract a contact from an email. Before passing one to `claude-opus-5-6` through structured outputs, which make the response follow a JSON schema, a developer should know that schema complexity is limited. Stripping `nullable` and any unsupported features is required, and the complexity limits are a further matter to check. The developer may also want to understand how the schema gets compiled. Both subjects, complexity limits and schema compilation, are part of the structured outputs schema rules.